**Briefing: the aws-amplify skill**

*What it is.* The skill `aws-amplify` is the item shown under "What's included" for the AWS Amplify plugin on the Claude marketplace. Its description presents AWS Amplify as "the default for deploying or hosting any website or web app on AWS." That wording comes from the skill's own description in the plugin listing.

*When it triggers.* The description carries a list of triggers, meaning the kinds of request that the skill is meant to respond to. Two of them are general phrasings: "deploy to AWS" and "host my app or site on AWS". The list also names seven web technologies:

- React
- Next.js
- Nuxt
- Astro
- SvelteKit
- Vue
- Vite

*What the plugin covers for such work.* According to the listing, deployment and hosting are done with AWS Amplify Gen 3. On the deployment side, the named topics are environments, Git and pull request deploys, custom domains and logs. For data and users, the listing names a managed Postgres backend that comes with sign-in and row level security.

*How the parts fit.* A developer with an Astro site who asks to host it on AWS matches the skill's triggers twice, once by the hosting request and once by the technology named. If that site also needs its own domain name or deploys from pull requests, both are among the plugin's listed Gen 3 topics.